**Clear attestation and the saved comment**

The **Clear attestation** action on the Security posture page in claude.ai deletes the comment that was saved with the attestation. A comment is deleted whether or not the person clearing can see it, so a hidden comment is lost along with a visible one. The deletion cannot be undone. A member who sees no comment on an attestation should therefore not assume that clearing it deletes nothing.